The BSD 2-Clause License, as reproduced in the third-party notices of the anthropics/skills GitHub repository, permits redistribution and use in source and binary forms, with or without modification, provided two conditions are met. First, redistributions of source code must retain the copyright notice, the list of conditions and the disclaimer. Second, redistributions in binary form must reproduce those same three items in the documentation and/or other materials provided with the distribution.